**Removing the Claude tab while leaving Code alone**

An organization running Claude Desktop 3P can switch off the Claude tab for its members without touching Code. The Claude tab goes away when the feature that merges chats and longer tasks into a single experience is disabled in the Enterprise Admin Console. That feature is Unified Claude, which current versions of Claude Desktop enable by default.